**We store "USA" and "PST" in user profiles. Can I pass those straight to web search?**

*Hoping to skip a mapping step when I build the location for Claude's web search tool.*

You'll need the mapping. In the tool's `user_location` object, which localizes search results, `country` takes a two-letter ISO 3166-1 alpha-2 code, so the United States is `US` and not the three-letter `USA`. The Claude API rejects an unsupported country code with a 400 error.

For `timezone`, provide an IANA time zone ID. A user in California would get `America/Los_Angeles`. After conversion, the tool entry looks like this:

```json
{
  "type": "web_search_20250305",
  "name": "web_search",
  "user_location": {
    "type": "approximate",
    "country": "US",
    "timezone": "America/Los_Angeles"
  }
}
```